# Troubleshooting: the advisor's result has no `text` field

**Symptom.** A Messages API application uses the advisor tool (beta header `advisor-tool-2026-03-01`), which lets the executor model that does the task consult a stronger advisor model. The request succeeds, but code that reads `content.text` from the `advisor_tool_result` block finds this instead:

```json
{
  "type": "advisor_tool_result",
  "tool_use_id": "srvtoolu_abc123",
  "content": {
    "type": "advisor_redacted_result",
    "encrypted_content": "EqQBCkYIBRgCIiQ5ZjE0N2M2OC0yYWIxLTRkZTktYjA3ZC1hZTUyMzkxYjhkMmU..."
  }
}
```

**Cause.** The call worked. Successful advice comes in two variants, told apart by `content.type`: `advisor_result` puts plaintext in `text`, and `advisor_redacted_result` puts encrypted advice in `encrypted_content`. The advisor model determines which one arrives. Five models give plaintext: Claude Opus 4.8, Claude Opus 4.7, Claude Opus 4.6, Claude Sonnet 5 and Claude Sonnet 4.6. Every other advisor, `claude-opus-5-6` among them, gives the encrypted form.

**If the application doesn't need to see the advice.** Keep the advisor as it is. Return the block in later requests exactly as received, and the server decrypts it so the executor can use it. The rule against altering the block applies equally to plaintext results.

**If the application must display or log the advice.** Set the tool's `model` to a plaintext advisor that the executor accepts, for example `claude-opus-4-8` with a `claude-sonnet-5` executor. Check the pairing first: certain executors work only with advisors whose advice is encrypted, and with those the application has no readable option.